Naming a server after its host and port causes trouble when an MCP connector integration moves to Claude Opus 5.6. That model rejects some server names, including `localhost:8080` with its colon. Anyone arriving from Claude Sonnet 5 or 5.5, or from Claude Opus 4.1, 4.5, 4.6, 4.7, 4.8, 5 or 5.5, should review the names in use. No change is needed for a short name built from ASCII letters, digits, hyphens and underscores, for instance `example-mcp`.